Each tool that Claude might find through tool search in the Claude API needs its full definition in the `tools` array, with `name`, `description`, `input_schema` and `defer_loading: true`:

```json
{
  "name": "my_tool",
  "description": "Full description here",
  "input_schema": {
    "type": "object"
  },
  "defer_loading": true
}
```

When one is left out and a `tool_reference` block points to it, the request isn't processed. The failure is HTTP 400 with type `invalid_request_error` and a message naming the missing tool, such as "Tool reference 'unknown_tool' not found in available tools".